**`/login` under in-app cloud sign-in in Claude Code**

`/login` is the command that a developer must run where Claude Code signs developers in to a cloud provider in-app through the Enterprise Admin Console connection. Claude Code refuses each prompt until that sign-in is done, and the developer's own cloud credentials don't sign model requests. This covers in-app Google sign-in from Claude Code 2.1.340, and in-app Workforce Identity or Entra ID sign-in from 2.1.345 (a `broker` flow needs browser sign-in allowed). With those last two, Claude Code also sends the developer's access token to the organization's OpenTelemetry collector if **Collector authentication** is **Reuse the inference credential**.